A bookkeeping tool uses Claude to pull invoice totals from a vendor portal where the browser is already signed in. The tables are awkward to read, and the developer considers letting Claude run a script in the page to extract them.

In the Claude API's browser use tool, that ability is the `javascript_exec` member, which is off by default. It runs with the page's full privileges, so it should be used only in browser sessions that hold no credentials. The signed-in portal session fails that test, and the member should stay off there; `read_page` and `screenshot` remain available.

For a separate session with no credentials, such as one reading public price lists, it can be enabled if the application's executor implements it and the task needs it:

```json
{"type": "browser_toolset_20260801", "configs": {"javascript_exec": {"enabled": true}}}
```